**Is reasoning in a tool loop stable on AWS, Google Cloud, and Microsoft?**

Yes, on all three. AWS has Amazon Bedrock, Amazon Bedrock (bedrock-runtime), and Claude Platform on AWS. Google Cloud has Claude Models on Google Cloud in both its Anthropic managed and Google managed forms. Microsoft has Microsoft Foundry, and the Claude API itself is stable too. Zero data retention (ZDR) eligibility applies, subject to restrictions for Covered Models. The Claude feature with this status is thinking with tool use.